A car dealership group adds a location whose Slack workspace sits in an Enterprise Grid that is already connected to Claude Tag. The developer tries to add the workspace by hand and is refused.

Claude Tag read-only mode blocks exactly that step: manually adding a workspace of a connected Grid is refused, for organization owners as well. The dealership still has a simple route. When someone uses Claude in the Grid workspace for the first time, the workspace is set up automatically, and the mode allows it. For a workspace or Grid with no connection yet, an organization owner is allowed to make a new one. The set of workspaces can therefore grow while the mode is on. These rules accompany the Claude Tag API, which is in beta and restricted to Claude Enterprise organizations.